**Claude Console sessions on Claude Platform on AWS are organization-wide**

A Claude Console session on Claude Platform on AWS spans the entire organization rather than a single workspace. Certain Console pages skip IAM action checks. On them, a principal holding either Console role, Admin or Developer, can view usage, cost and rate limits for the full organization regardless of its IAM policies. For this reason, grant `AssumeConsole`, the IAM action that opens the Console, only to principals who may see and act on the whole organization.